**Worked example: a reading list across Claude Opus and Sonnet versions**

An engineer wants to read Anthropic's detailed documentation, published as system cards, for the Opus and Sonnet models from Claude 4 through version 5. She needs to know how many documents to collect.

She begins with the family card. The Claude 4 models are documented in a single Claude 4 System Card, so https://www.anthropic.com/claude-4-system-card is item one.

Next come the Opus point versions, which get one card apiece:

- Claude Opus 4.1: https://www.anthropic.com/claude-opus-4-1-system-card
- Claude Opus 4.5: https://www.anthropic.com/claude-opus-4-5-system-card
- Claude Opus 4.6: https://www.anthropic.com/claude-opus-4-6-system-card
- Claude Opus 4.7: https://www.anthropic.com/claude-opus-4-7-system-card
- Claude Opus 4.8: https://www.anthropic.com/claude-opus-4-8-system-card

Those five bring the list to six. Sonnet adds two more: https://www.anthropic.com/claude-sonnet-4-5-system-card for Claude Sonnet 4.5 and https://www.anthropic.com/claude-sonnet-4-6-system-card for Claude Sonnet 4.6. The count is now eight.

At version 5 the two lines are still documented independently. She adds Claude Opus 5 (https://www.anthropic.com/claude-opus-5-system-card) and Claude Sonnet 5 (https://www.anthropic.com/claude-sonnet-5-system-card), which makes ten documents.

A colleague then asks her to include Claude Haiku 4.5. That model is the sole subject of the card at https://www.anthropic.com/claude-haiku-4-5-system-card, so the final list holds eleven links.